**Deciding which app to speed up first**

Mei leads a two-person team at an online furniture retailer, with time to optimize only one Claude API integration. A chat assistant sends the same long returns policy with requests all day long. A second job sends a style guide once a week.

Prompt caching, which reuses Claude's saved preprocessing when content is sent again, is most effective when the same content appears extremely frequently in requests. The chat assistant is the clear choice. Its initial request writes the returns policy to the cache, and the stream of follow-ups reads from it, with faster responses and lower cost on the cached portion. Each reuse also refreshes the default 5-minute timer at no extra cost.

The weekly job is a poor fit, since even the optional 1-hour lifetime ends long before the next run.